**Meeting notes: planning around the retirement window for Claude Haiku 4.5**

*Topic: our transcript-labeling pipeline, which runs on Claude Haiku 4.5.*

**Where the model stands.** Marco summarized its lifecycle. Claude Haiku 4.5 came out on October 15, 2025. Its status is active (legacy): it is still available, but Claude Haiku 5.5 has become the current Haiku model and is the one Anthropic suggests considering for migration.

**The date.** Lena had written "shuts down October 15, 2026" on the roadmap. We corrected this. The commitment is that retirement comes *not sooner than* October 15, 2026, so that day is the earliest possibility and not an announced shutdown.

**How we track it.** The Model deprecations page, https://platform.claude.com/docs/en/about-claude/model-deprecations, records lifecycle status and retirement commitments for every Claude model. It is where we check how long a legacy model stays available.

**Cost baseline.** To compare with a future move, we recorded today's base rates for Claude Haiku 4.5: $1 for each million input tokens and $5 for each million output tokens. Last month the pipeline used 30 million input tokens and 2 million output tokens, or $40 at base price. The Batch API discounts input and output alike by 50%, so the same volume sent that way comes to $20.

**Actions**

- Lena rewords the roadmap entry to "earliest retirement: October 15, 2026."
- Marco reviews the Model deprecations page at each monthly planning meeting.
- Dana prices the same volume for Claude Haiku 5.5 from the Pricing page, https://platform.claude.com/docs/en/about-claude/pricing, which holds the complete list along with batch discounts and prompt caching rates.